Two data handling statuses cover Claude's mid-conversation system messages, the instructions appended inside a conversation's `messages` array: HIPAA eligibility, and zero data retention eligibility with restrictions for Covered Models. A developer checking which call those statuses refer to will find a single endpoint named. It is the Messages API's `/v1/messages`, used with messages whose `role` is `"system"`.